Managing the panelists of a Zoom webinar through the API involves three OAuth scopes, per the Zoom plugin's granular-scopes reference in Anthropic's knowledge-work-plugins repository. Listing panelists maps to `webinar:read:list_panelists` and adding them maps to `webinar:write:panelist`, with `:admin` and `:master` forms given for each, as they are for removal. Removing one panelist and removing every panelist are separate endpoints that share a single scope, `webinar:delete:panelist`.